Marisol administers Claude for a landscape architecture firm. A designer tells her that he tried to remove an outdated site plan from a Claude project and it is still there. She wants to confirm that the attempt happened and find out which file it involved.

The Claude Compliance API keeps an activity feed for the organization at `GET /v1/compliance/activities`. A failed request to delete a file from a Claude project appears there as `claude_project_file_deletion_failed`, so she filters by that type:

```
GET /v1/compliance/activities?activity_types[]=claude_project_file_deletion_failed
```

Each record carries `claude_project_id` for the project. The file that was not deleted is named in `claude_file_id`, a tagged ID such as "claude_file_01HX...". That field is optional and can be null, so some records may identify the project without naming the file.